Claude Models on Google Cloud (Anthropic managed) is the Claude API operated by Anthropic and reached through your Google Cloud project. It launched on October 22, 2026. Access is controlled by Google Cloud IAM, and billing is handled by Google Cloud Marketplace. Fast mode, the option for faster output, is available for Claude Opus 5.5 on this platform.